# How the Zoom Video SDK for Web Is Layered

Anthropic's knowledge-work-plugins repository on GitHub contains a partner-built Claude plugin for Zoom. Its video-sdk skill carries an API reference for the Zoom Video SDK for Web, which presents the SDK as a hierarchy:

```
ZoomVideo (module)
  └── VideoClient (singleton)
      ├── Stream (media operations)
      └── Feature Clients (chat, recording, etc.)
```

At the top sits the `ZoomVideo` module, whose static members manage the client itself. `createClient()` creates the `VideoClient`, or returns it if it already exists, because the client is a singleton. `destroyClient()` destroys that instance and returns `Promise<void>`. `VERSION` is a string that holds the SDK version.

The `VideoClient` is the doorway to everything below it. The first branch is the `Stream`, the object responsible for media operations, which `getMediaStream()` returns. The plugin's reference attaches a warning to this getter: it must be called after the client has joined the session.

Feature clients make up the second branch, and each has its own getter on `VideoClient`. Chat comes from `getChatClient()`, recording from `getRecordingClient()`, transcription from `getLiveTranscriptionClient()`, and live streaming from `getLiveStreamClient()`. Subsessions, whiteboards and broadcast are reached through `getSubsessionClient()`, `getWhiteboardClient()` and `getBroadcastStreamingClient()`. The RTMS client, of type `RealTimeMediaStreamsClient`, comes from `getRealTimeMediaStreamsClient()`. Two getters differ slightly from the pattern. `getCommandClient()` returns a type named `CommandChannel`, and `getLoggerClient(options?)` is the only one listed with a parameter, an optional `options` argument.